A marketing assistant wants to hand Claude a list of sixty competitor pages, go to a meeting, and return to a finished comparison. Per-site questions would stall the job while he is away. His laptop runs Claude Desktop 20.24353.0 on third-party (3P), with Claude in Chrome, Anthropic's browser extension, connected.

Putting the task in **Skip all approvals** fits. In Claude Desktop 20.24353.0 or later, Claude uses most sites in such a task without asking the user.

"Most" leaves two exceptions that apply in every mode. On a site that Anthropic rates as high-risk, Claude still asks before each action, so the task may wait for him there. A site that the admin has blocked can't be used at all. Earlier versions, such as 20.10192.0 to 20.12914.0, follow different rules.